Two older agents power a moving company's quoting tool: one on Claude Opus 4.5 and one on Claude Haiku 4.5. Both should think over each distance lookup before the next call, and the developer is checking which hosting options allow that.

For these two models, interleaved thinking (reasoning between tool calls) is a beta. It works only in the Messages API, with the deprecated extended thinking and the `interleaved-thinking-2025-05-14` beta header.

The beta covers both models on platforms that include the Claude API, Amazon Bedrock (bedrock-runtime), Claude Platform on AWS and Claude Models on Google Cloud (Anthropic managed). Plain Amazon Bedrock is narrower and covers Claude Haiku 4.5 alone, so the Opus 4.5 agent needs one of the other platforms. Managed Agents offers no route here either, because neither model is listed for interleaved thinking through it.